`endChat` ends the session in a Zoom Virtual Agent integration. The virtual-agent skill of the Zoom plugin for Claude places it in the seventh and final lifecycle step, paired with a second action: detaching the event handlers. Those callbacks were registered back in step three, after the Zoom Campaign SDK (`zcc-sdk.js`) became ready.